**Helper checks and API checks on a started thread**

The SDK helper and the Claude API each guard different fields of a message thread (beta, header `message-threads-2026-08-12`) after its first response. The helper handles `system` and `tools`: it refuses a turn that changes either one. The API handles fixed fields, whose values must match what is stored with the thread. A request with a different value gets a 400 error with the code `thread_fingerprint_mismatch`, and the message names the fields.